Export is the command that turns a Claude artifact into a file for use outside Claude. An artifact is work such as a deck, doc or sheet that Claude builds and keeps on its own hosted page. You can reach Export in two places: open Share, or open the artifact's title menu, and then choose Export. Pick the file format that the destination requires, for example PowerPoint for a deck.